**`file_id`, base64 and the first request**

`file_id` and base64 are the forms to use on the Claude API for an image or document that later turns of a preserved thinking conversation will keep referring to. The choice has to be in place from the very first request. Converting an earlier block away from a `url` source partway through is itself an edit to the history, and the prefix check, which asks whether the conversation before a `thinking` block is unchanged, depends on that history.